A finance team that wants to charge Claude Tag costs back to individual Slack users can do so on Enterprise, where per-user rows come from the cost endpoint of the Analytics API. Capping an individual's spend is not possible. Channel and group DM work draws on the organization balance, and the available limits are set for the organization and for each channel. Only one-to-one DMs from people without a connected Claude account carry a built-in per-person limit.